The owner of an internal documentation server notices that her logs show an error reply to one of the first messages from Claude's platform. The matching trace step isn't marked as failed, and the tools work. She suspects the tracing missed something.

This is defined behavior of the Claude API's OpenTelemetry MCP client spans, which record each request or notification the API sends to an MCP server through the Messages API's or Managed Agents' MCP connector. When the API sends a `server/discover` request and then connects with `initialize` instead, the status of the `server/discover` span is unset, even if the server returned an error.

Span status has three values: `OK` for a completed step, `ERROR` for a failed one, and unset. An alert on `ERROR` won't fire for this span, so she finds it by `mcp.method.name`.